`/regulatory-legal:cold-start-interview`, the setup command of the `regulatory-legal` plugin in Anthropic's `claude-for-legal` repository, can resume an unfinished interview. When it is run again and finds a paused configuration, the skill has Claude greet the user with: "Welcome back. You paused at [section]. Your earlier answers are saved. Pick up where we left off, or start over?" Claude is also told not to re-ask questions that were already answered.